Encryption key events and customer-owned storage events are two groups of event types in organization webhooks, a Claude API beta. Each group reports both a problem and a recovery. An encryption key event means that your key management service (KMS) keeps refusing one of your customer-managed encryption keys, or that the key works again. A customer-owned storage event means that one of your buckets failed Anthropic's daily check, or passed it again.